**Federation rule token, `org:admin` scope, trying to remove a departing admin. Doesn't the scope cover it?**

No. The scope is what sensitive Admin API actions generally require in a Claude Console organization, but managing admins also depends on the type of credential. An access token from a federation rule with the `org:admin` scope can't invite an admin, give a member the admin role, or change or remove an admin.

For this removal, an admin can sign in with the `ant` CLI and use that access token, from an allowlisted address if IP allowlisting is on. An automated job that has to manage admins can use an API key once an admin turns on the exception for API keys, though anyone who finds a leaked key then gains the same power.